**An error after replacing the tool list in a Ruby tool runner**

A tool runner in the Anthropic Ruby SDK (beta, `client.beta.messages.tool_runner`) keeps its conversation in a message thread by default, and in that mode it does not accept a new `tools:` value set through `#params`. Passing `thread: false` permits the edit, at the price of missing the prompt cache. With the `inline-tools-2026-09-15` beta, `#add_tools` and `#remove_tools` send the change as a message instead. The exception raised for the rejected edit on a thread is `Anthropic::Errors::Error`.